# Worked example: a timeout fix under the June 2026 tool changes in Claude Code

A developer asks Claude Code to change a timeout value in `src/server.js`. The installation is version 2.1.163, a native build with embedded search. Four changes from June 2026 shape the run.

**Choosing tools.** The developer lists Grep and Glob explicitly in the `--tools` flag. Claude Code 2.1.162 (June 3, 2026) made that listing provide the dedicated search tools on native builds with embedded search. Earlier versions silently ignored those two names.

**A failure in a batch.** One batch of parallel tool calls contains a Bash command that runs the tests and another that runs `grep timeout src/server.js`. The test command fails. Claude Code 2.1.161 (June 2, 2026) stopped a failed Bash command from canceling the other calls in its batch, so each tool returns its own result and the `grep` output still arrives.

**Editing without a separate Read.** The `grep` command viewed one file. Under Claude Code 2.1.160 (June 2, 2026), single-file `grep`, `egrep` and `fgrep` commands began satisfying the read-before-edit check, so Edit can change `src/server.js` directly.

**Feedback from a hook.** The project has a Stop hook that notices the tests still fail. It returns a message in `hookSpecificOutput.additionalContext`. Claude Code 2.1.163 (June 4, 2026) allowed this for Stop and SubagentStop hooks: Claude receives the feedback, the turn keeps going, and nothing is labeled a hook error.